**What goes in `{project_id}`?**

*New to the Claude Compliance API. I want to call `GET /v1/compliance/apps/projects/{project_id}`, but I'm not sure what value to fill in. The project's name? And where would I find it?*

Use the project ID, which is different from the name. The `project_id` path parameter is a string, and its value is the ID exactly as the Compliance API's projects list endpoint returns it. A typical one looks like `claude_proj_abc123`. So list the projects first, copy the ID of the one you want, and place it in the path, giving for example `/v1/compliance/apps/projects/claude_proj_abc123`. Other prefixes such as `chan_` are also in use, so pass along whatever the list endpoint gave you without changing it.